**Q: I'm new to PR Steward. On my own pull requests it never kicks in automatically. Is there something I'm supposed to switch on, or a way to call it?**

Two settings can stop Claude Code's PR Steward from starting by itself. One belongs to the GitHub repository: it may be set to **Manual**. The other is your own PR Steward option, which may be **Off** or **Only when tagged**.

With any of those values, you can still start PR Steward on a person's pull request, such as your own, by commenting:

```
@claude steward
```

That advice is for pull requests opened by people, since bots' pull requests follow separate rules. There's also an exception for teammates: if the pull request is a teammate's and their own option is **Off**, ask them to post the comment.